A prompt engineer asks his administrator whether the team is able to rate test responses and pass those ratings to Anthropic. The same morning, an analyst asks whether the interface she wants for her analytics job is switched on. The administrator would rather answer both from one lookup.

The Compliance API endpoint `GET /v1/compliance/organizations/{organization_id}/settings` returns the settings currently enforced for an organization, and two true/false entries cover these questions.

`api_workbench_feedback_collection_enabled` tells whether members of a Claude Console organization can rate responses in the Workbench and share that feedback with Anthropic. `analytics_api_enabled` tells whether the Analytics API is on; its admin setting is labeled "Analytics API", though labels can change and differ between organizations.

An entry may be missing, because settings that administrators cannot change or that are unavailable to the organization are omitted.